Lucía builds a mobile app on her own and keeps the code in a few GitHub repositories. A regular automated review appeals to her, but she has no server and no wish to look after cron jobs.

Claude Code routines fit her better than a self-scheduled reviewer built with the Claude Agent SDK. Routines suit solo developers who want their own GitHub repositories reviewed on a schedule. Lucía configures a prompt, the repositories and any connectors one time, and Claude runs the routine on managed infrastructure from then on.

Two conditions apply as of August 26, 2026: routines are in research preview, and they run on Claude subscription plans. If Lucía later decides to run the scheduler and review environment herself, the Claude Cookbook recipe "Build a scheduled repository reviewer" covers that route.